Older Ruby projects that upload files to Claude may still attach a beta header left over from the time when the Claude Files API was in beta. Such code can move to the current form, in which the Anthropic Ruby SDK (1.64.0 or later) handles files through `client.files` and no header is involved. The string that marks this older code, and the one to look for when migrating, is `files-api-2025-04-14`.